**Design note: building a Claude artifact that other people will open**

An artifact can behave differently for its viewers than for its author. These points shape what to build and how to share it.

**Connected apps follow the viewer.** When an artifact pulls from connected apps, it uses the connections of the person looking at it. A viewer who lacks access to a data source sees an error in that part of the artifact in place of the author's data. A Claude Data dashboard shared with live sharing (beta) is the exception: it shows people in the organization results from the sharer's connection.

**Saved information may be common to all users.** Some artifacts store entries, such as a shared tracker's items, that everyone who opens them can see. Anyone entering sensitive information should first check whether shared storage is in use.

**Link-only visitors get less.** With "Anyone with the link," a visitor who is outside the organization or signed out sees the artifact, but features that depend on Claude or connected apps don't work, and comments can't be seen or added. Outsiders who sign in can read saved information without changing it. Signed-out visitors can't see it, so an artifact that keeps most of its content in storage shows them little or nothing. On Pro, Max, and Ultra plans, an outsider is anyone other than the owner.

**Some artifacts can't use a link at all.** This applies to those that connect to other websites, and to those with an uploaded file that's still being checked or didn't pass.

When you're the viewer, open artifacts only from trusted people and treat them like files from an unknown sender.